Keeping a particular built-in tool, such as Agent, out of eval runs is something plugin authors can do from version 2.1.299 of Claude Code, Anthropic's agentic coding tool. The `claude plugin eval` command gained two means for it in that release. One is the `disallowed_tools` field on a case, and the other is the command-line flag `--disallow-tools`.